# Design note: what an SSH host can reach with Claude Models on Google Cloud (Anthropic managed)

This note covers Code sessions over SSH in Claude Desktop on 3P.

**What crosses to the host.** Unless a launcher on the host starts the session, Claude Desktop passes the host a token: either the helper script's token or the token of in-app Google sign-in with the default scopes. The SSH user or a root user can get that token. They can also read a credentials file or gcloud sign-in stored on the host, and commands, hooks, and local MCP servers there may be able to use the file.

**The in-app sign-in token.** In Claude Desktop 20.12914.0 or later, with **Google OAuth scopes** empty or no wider than the default, the token lasts an hour and Claude Desktop renews it. It gives access only to Claude on Google Cloud and to the user's name and email address.

**Other credentials.** A file or token from a user's gcloud sign-in also carries that user's other Google Cloud permissions. For a credentials file on the host, and for a helper script's token, use an identity whose only role is `roles/claude.user`, such as a dedicated service account. Two limits remain. That identity can still read and change resources in every workspace in the project, and Claude Desktop also uses the helper script's identity for sessions on the device.

**Placement rules.**

- A service account key is a long-lived secret. Put the file only on hosts that you trust, readable only by the SSH user.
- List only trusted hosts in `sshHostAllowlist`.